**Cache breakpoint rejected on my temporary reminder**

*I mark the last block of every request for caching. Today the last block was a one-off reminder, and I got this:*

```text
messages.3.content.0: cache_control is not permitted on a turn-scoped system message (clear_at: 'next_user_message')
```

Your reminder is a turn-scoped system message: a `role: "system"` message in the Claude Messages API marked `clear_at: "next_user_message"`, which stops rendering once a later user message arrives. It requires the beta header `mid-conversation-system-clear-at-2026-08-21`.

These messages hold text only. Four things are disallowed on them: `cache_control`, `tool_addition`, `tool_removal` and `output_config`. A cleared message is never part of a cache key, so move the breakpoint to the last block of the preceding user turn. For tool changes or `output_config`, send a separate system message without `clear_at`.